**Nobody on our team has touched Publishing in Claude Enterprise. A friend at another company says it's off by default, so are we fine leaving it?**

Don't rely on your friend's setup. When no one in an organization has picked a Publishing value, a default applies, and that default differs between organizations. Look at which value yours has.

The check is worthwhile because Publishing decides whether members can submit a skill or plugin to the organization library, from which it can reach your whole organization. It takes one of three values: "Off", "Requires review", or "Open". You'll find it with the other create-and-share settings in Organization settings.